A ticketing startup sells its support agent to venues that run on different clouds. The agent depends on Claude sending correctly typed arguments to a seat-change function, and the lead engineer needs to know whether that behavior is production-ready everywhere they might deploy.

Strict tool use, set with `strict: true` on a tool definition so that Claude's tool inputs follow its JSON Schema, has stable status on each of these platforms:

- Claude API
- Amazon Bedrock, and Amazon Bedrock (bedrock-runtime)
- Claude Platform on AWS
- Claude Models on Google Cloud, in both the Anthropic managed and Google managed forms
- Microsoft Foundry

A venue on AWS, Google Cloud or Microsoft Foundry can therefore have the seat-change tool marked strict, provided the agent uses a model that supports strict tool use, such as `claude-opus-5-6`.